The estimated reach panel appears during the creation of a Claude survey, and the admin checks it along with the preview before scheduling. It reports three figures: how many users are in the selected audience, how many are active in Cowork or chat, and the expected number of responses. Surveys are short in-product questions that admins send to users, available in beta for Enterprise plans.